# Reference Card: Helpers in the Anthropic Go SDK `param` Package

Import path: `github.com/anthropics/anthropic-sdk-go/v2/packages/param`. The entries below control how request fields for the Claude API are serialized. In the examples, `p`, `Point` and `FooParams` are stand-ins for real request values and types.

**`param.Opt[T]`** is the type of most optional primitive fields. Such a field is tagged `omitzero` and travels only after you assign it through a constructor in the `anthropic` package, such as `anthropic.String(string)` or `anthropic.Int(int64)`. An assigned zero counts as set, so `anthropic.Int(0)` is transmitted.

**`param.IsOmitted(any)`** checks the presence of any field tagged `omitzero`. Use it as well to find out whether one of the `Of`-prefixed variant fields in a request union is set.

**`param.Null[T]()`** and **`param.NullStruct[T]()`** produce JSON `null`. The first replaces a `param.Opt[T]` value and the second replaces a struct `T`. **`param.IsNull`** recognizes both.

```go
p.Name = param.Null[string]()
p.Point = param.NullStruct[Point]()

param.IsNull(p.Name)  // true
param.IsNull(p.Point) // true
```

**`param.Override[T](any)`** substitutes a custom value where a struct would normally be serialized.

```go
custom := param.Override[anthropic.FooParams](12) // a number, not an object
```

**`param.SetJSON`** attaches raw JSON to a parameter value, as in `param.SetJSON(b, &params)`. It needs SDK v1.20.0 or later. When the goal is to rebuild parameters from JSON that you stored earlier, prefer it to `param.Override[T](any)`, which is the more general tool. `param.SetJSON` spares you from writing out the type parameter, and a reader can see that a round trip is intended.